The problem-set coverage rules in the math reference of Anthropic's `k12-lesson-plan-creation` skill define when a structural case, one form of problem within a standard, counts as covered. A case that appears only in prose does not count, whether that prose is the SWBAT in the learning goal, an anticipated challenge, a teacher move or the Discuss notes. If the prose names a case, a numbered problem must present it to students. An all-hard set fails coverage exactly as an all-easy set does. A required case is never relegated to an optional extension or bonus, since most students would never meet it.